The SDK and the `ant` CLI handle pagination for the Usage and Cost Analytics API cost report, including the beta Claude Enterprise report by claude.ai project and project tag, by requesting every page on their own. cURL leaves that work to you. Take `next_page` from the response, repeat the identical request with `page` set to that value, and continue until a response has `has_more` equal to `false`.